Scrolling through autocomplete, a developer at a public library's events team hunts for a place to type a password next to the Slack tool server's address. She is defining, in Go, an agent that announces author talks.

Claude Managed Agents, reached through `client.Beta` in the Go SDK, leaves authentication out of that declaration. Servers that offer tools over MCP are listed in the `MCPServers` field of `anthropic.BetaAgentNewParams`, and every element has the type `anthropic.BetaManagedAgentsURLMCPServerParams`. An element identifies its server with a `Name` and a `URL`:

```go
MCPServers: []anthropic.BetaManagedAgentsURLMCPServerParams{{
    Name: "slack",
    URL:  "https://mcp.slack.com/mcp",
}},
```

Her Slack credentials belong in a vault, the credential store that a session attaches through `VaultIDs` when `client.Beta.Sessions.New` is called. The two fields above complete her server declaration.